Tomasz realizes that last Tuesday he wrote down the wrong date for his client's promised pay stubs in a consumer debt case. His instinct is to open the old record and fix the line.

The client communication log in the legal-clinic plugin (Claude for Law School Clinics, from anthropics/claude-for-legal) does not work that way. Each case's `log.md` in `client-comms/` is append-only, and past entries are never edited. When something was wrong or needs clarification, the fix is a new entry that references the old one. The folder's README gives the reason: the record of what was said and when is part of the client file, and "rewriting history defeats the purpose." Tomasz leaves Tuesday's entry untouched and adds a new one that points back to it and states the correct date.